A Mac user preparing for Anthropic's slide-deck eval exercise has to get one Anthropic command-line tool, and `brew` provides it in a single line: `brew install anthropics/tap/ant`. Participants on Linux or Windows are pointed to the docs for their installation steps instead. The tool installed this way is the `ant` CLI, and these instructions come from the README of the Eval-Driven Agent Development workshop in the cwc-workshops repository. Running `ant --version` afterwards checks the install.